Monday's inbox at a job shop holds five requests for pricing, and no two look alike. The estimator has a bundle of drawings, a long parts list, a download from a buyer's supplier site, a snapshot of a print covered in pen marks, and an email chain forwarded by sales.

The customer-inquiry-intake skill in the Claude for Manufacturing plugin, found on the claude.com marketplace, reads a customer RFQ (request for quotation) "in whatever shape it arrived". The listing's examples are a PDF drawing package, a 40-line spreadsheet, a portal export, a phone photo of a marked-up print, and a forwarded thread. Each of the estimator's five items matches one of those shapes, so Claude can be asked to read them as they came.

Quoting make-to-order jobs from drawings is also among the kinds of work the plugin covers.